Having just stored access settings for a restaurant's menu-update agent, the developer glances at the returned JSON and sees `null` where the requested permission should be. The request itself went through, so it is tempting to carry on.

For workload authorization grants, a beta feature of self-hosted Claude Managed Agents, reading that response is a required step. The agent's access is described by a `wag` credential in a vault, and the response should show the scope and tenant that were sent. If either one is missing or `null`, the developer deletes the credential and adds it again by the documented request.

The scope matters because, without one, the authorization server's rules set the access. A developer who used the `ant` CLI should pass `auth` in the `--auth` flag when re-creating the credential, because some releases silently drop `scope` from standard input.